**Network proxy keys and the Enterprise Admin Console (Claude Desktop)**

The network proxy keys for Claude Desktop belong in a managed profile, even on devices that take their configuration from the Enterprise Admin Console. The console can't set these keys. A managed profile is a macOS configuration profile, a Windows registry policy, or the Linux file `/etc/claude-desktop/managed-settings.json`. One side effect applies: when the profile contains only the network proxy keys, the device ignores the console's `relaunchEnforcementHours` value and uses the default of 24 hours.